**Why is `attempt = 0` sitting in the middle of this Claude retry loop? It looks like a bug.**

The reset is deliberate: the cap counts consecutive failures, and total failures over the run don't matter. A streaming beta tool runner in the TypeScript SDK goes through many turns, and each time a turn's `finalMessage()` resolves, the counter returns to 0.

```typescript
for (let attempt = 0; ; attempt++) {
  try {
    for await (const messageStream of runner) {
      for await (const event of messageStream) {
        // handle events
      }
      const message = await messageStream.finalMessage();
      attempt = 0;
      // check message.stop_reason here
    }
    break;
  } catch (err) {
    if (err instanceof Anthropic.APIError || attempt >= 2) throw err;
    runner = client.beta.messages.toolRunner({ ...runner.params });
  }
}
```

The outer loop has no exit condition of its own, so the `break` leaves it once the runner finishes without error. If your `stop_reason` checks throw their own error class, add it to the rethrow condition.